**Troubleshooting: sign-in setup falls short of CVP Specialized Access**

Specialized Access is an access level in Anthropic's Cyber Verification Program (CVP). Its multi-factor authentication (MFA) rule applies from the time the customer gets access. Below, Approved Users are the people admitted under the grant, and the Granted Workspace is the workspace it covers.

**Finding: staff approve a push notification or type an authenticator-app code.**
Neither counts as phishing-resistant. SMS, voice, and emailed codes do not qualify either. Move staff to a FIDO2/WebAuthn security key, a passkey (kept on the device or in a password manager), or a smartcard/PIV. The definition is consistent with the CISA fact sheet "Implementing Phishing-Resistant MFA" and NIST SP 800-63B-4.

**Finding: email magic-link sign-in still works.**
It must be disabled.

**Finding: security keys protect the workspace login and nothing else.**
The requirement covers five areas:
- every account that can sign in to the Granted Workspace or holds credentials for it;
- Approved Users' accounts at your identity provider;
- AWS, Google Cloud, or Azure identities that can call the model;
- administrative access to anything that issues or stores model credentials;
- any virtual desktop or enclave you use to meet the CVP requirements.

**Finding: a user has a company-domain address but signs in outside single sign-on.**
The domain alone is not enough at this level. Approved Users need organization-domain identities federated through your single sign-on, and non-federated accounts are not permitted, just like personal and webmail accounts. Teams used to Red Team Access may miss this, because that level's account rule asks for the customer's domain without listing single sign-on.